**Review notes on a draft internal guide to Security posture attestations**

A teammate drafted a guide to the Security posture page in claude.ai, where people attest to how the organization stands on security controls. Anthropic stores an attestation as fields (including control, value, dates, and the attesting account) and a comment, the written answer saved with it. Four draft statements need correcting.

**Draft: "Deleting a user's account removes their attestations."** The attestation survives. Its fields are kept without that person's account, and the comment is kept. Only the account drops out of the fields.

**Draft: "While Security posture is turned off, admins can still clear old comments on the page."** They cannot. When Security posture is turned off or not available to the organization, nobody can see or clear attestations or comments on the Security posture page. Both parts remain stored throughout.

**Draft: "Once we set up CMEK, every comment is under our key."** CMEK stands for customer-managed encryption keys, and the key might not take effect immediately after setup. Any comment saved before the key takes effect stays under Anthropic's key. The guide should also say that the fields are not encrypted with the organization's key.

**Draft: "Attestations disappear when our custom conversation retention period passes."** That period has no such effect, and both the fields and the comment are kept. Storage continues until someone clears the attestation or Anthropic deletes it along with the organization.